**How Anthropic identifies its marketing email**

Anthropic, the company behind Claude, sends marketing communications by email, and it gives recipients one consistent way to recognize them. Every marketing email from Anthropic comes from an address that ends in anthropic.com or claude.com. Two domains are in use, so a message from a claude.com address fits the pattern just as well as one from an anthropic.com address. The rule exists to help people tell legitimate Anthropic marketing apart from mail that only appears to come from the company. It describes marketing communications specifically.

The official marketing addresses have a second property that matters to anyone tempted to hit reply: they are outbound only. An outbound-only address is one that is used to send mail, and the inboxes attached to Anthropic's marketing addresses are unmonitored, meaning that nobody watches them for incoming messages. A question, complaint or request sent back to one of these addresses is therefore going to a place where no one is looking for it.

Because the sending addresses are not a channel for getting help, a recipient with doubts about an email needs a different route. The Claude Help Center has a guide titled "How to Get Support" that explains the options for further assistance, and Anthropic directs people who are concerned about an email they received to that guide.

Taken together, a recipient checks the end of the sender's address for anthropic.com or claude.com, treats the marketing address as send-only, and turns to "How to Get Support" with any remaining concern.